# What a nonconformance report must answer

The claude-for-manufacturing plugin, in Anthropic's claude-plugins-official GitHub repository, keeps a set of handoff contracts. Each one defines the shape that one skill emits and another consumes. The NCR contract, at `shared/contracts/ncr.md` and at contract version 4, covers the nonconformance report. The `ncr-writeup` skill emits it and the `root-cause-capa` skill consumes it. Two chains use it: chain 2 (inspection to CAPA, or corrective and preventive action) and chain 5 (supplier escape to alternate source).

The contract defines a nonconformance report, or NCR, as the formal record that something did not meet its requirement. The report exists to answer four questions.

**What was found.** The answer is the observed condition, measured where possible. The contract's own illustration is "Hole diameter 0.512 in," not "hole too big."

**Against which requirement.** The report names the specific dimension, spec, standard clause or customer requirement that was violated. In the contract's words, "An NCR without a cited requirement is not an NCR."

**How many parts.** The count is rarely just the one part that somebody found. If the cause could have affected the whole run, the whole run is suspect until proven otherwise.

**Where the parts physically are.** This question is containment, which spans five different places, five different actions and five different urgencies.

The second question is enforced structurally. When the cited requirement is missing, `root-cause-capa` blocks and gives a pointer back to `ncr-writeup`.